A 404 for a Claude Tag channel identifier beginning `slch_` can mean that the channel now has a different identifier. This happens after a channel is removed and set up again, and it can happen to a channel that is not configured. Otherwise the value holds steady for as long as the channel stays set up. Retrying the old value keeps giving 404, so look the channel up by its Slack identifiers instead. In the Anthropic Terraform provider this identifier is the read-only `id` of `anthropic_beta_claude_tag_slack_channel`.